**Which credential saves EFS buckets and keys on Google Cloud?**

Saving buckets and registering an encryption key for Enterprise Frontier Safeguards (EFS, beta) on Claude models on Google Cloud both go through the Admin API, yet a Console Admin API key doesn't work for them. The platform needs an admin access token in `ANTHROPIC_AUTH_TOKEN`, with `ANTHROPIC_API_KEY` unset. That token comes from an admin sign-in with the `ant` CLI, under a profile named `admin`:

```bash
unset ANTHROPIC_API_KEY
ant auth login --profile admin --admin
export ANTHROPIC_AUTH_TOKEN=$(ant auth print-credentials --profile admin --access-token)
```